**Planning columns for a review item**

Lucía, a data engineer, is designing a table to hold flagged Claude messages that her team fetches. She needs to know what the outermost layer of each reply contains before she picks columns.

Her data comes from Get Review Item (`GET /v1/compliance/review/items/{item_id}`) in the beta Compliance API. A successful (200) response is a JSON object with `"type": "compliance_review_item"` and these top-level fields:

- `actor`: who the message is attributed to
- `content_expires_at`: the time by which to read and save the item
- `created_at`: when Anthropic received the call
- `details`: the message itself
- `item_id` and `organization_id`
- `read_reason`: why the item is readable
- `user_profile_id` and `workspace_id`

Three of her columns must allow nulls: `actor`, `user_profile_id` and `workspace_id`. She should also fetch early, since an item can stop being readable before `content_expires_at`.